A museum's exhibitions coordinator inherits a project and finds that a vendor was dropped last spring, with no explanation she can locate. Anthropic's article on how Slack builds human-agent teams gives three practices for treating conversation history as a knowledge base. First, default to public channels, because agents can only learn from what they can see; decisions made in direct messages (DMs) or private threads are invisible to them and stay lost to the organization. Second, ask an agent for the reasoning along with the record. The coordinator would ask why the vendor was dropped and how the context has shifted since. Third, connect more context. The article says tools like Slack and Claude are stitching together meetings, emails, calendars and document repositories, and that the more a team connects, the less it repeats itself.